Marta runs engineering at a mid-sized logistics firm and has been asked by her board how large European companies actually put AI to work once the pilot phase is over. She wants accounts that include the failures as well as the wins.

A recorded session from Code with Claude London fits that request. Titled "Building AI-native at enterprise scale: monday.com, Doctolib and Delivery Hero", it features three companies that its description counts among Europe's fastest-scaling tech companies, each of which made a different bet on Claude. The session covered what they built, where it broke, and how they stay ahead of a model that changes every few months. Marta can watch the recording from the session's page on claude.com and compare the three approaches before she reports back.